An identifier starting with `T`, such as `T0123ABCD`, is the one Slack uses for a workspace; it belongs to Slack and is not an identifier of the beta Claude Tag API. That API carries it in the string field `workspace_id` of `BetaClaudeTagSlackWorkspaceIdentifiers`. The identifiers Slack displays for a channel are likewise Slack's, and they are held in `BetaClaudeTagSlackChannelIdentifiers`.